Claude Fable 5 and Claude Mythos 5 offer one type of thinking: adaptive thinking. Extended thinking budgets are not supported on either model, so a developer cannot steer their reasoning by assigning such a budget. The thinking output that these two models return is summarized-only, which means the developer receives thinking in summary form and in no other form.